`TextRun` is the class in the `docx` JavaScript library that holds a piece of text together with its character formatting. The docx-js.md tutorial in Anthropic's Resume Generator demo shows the options `bold`, `italics`, `underline`, `color`, `size`, `font`, `highlight`, `strike`, `superScript`, `subScript` and `smallCaps`.

```javascript
new TextRun({ text: "Bold", bold: true }),
new TextRun({ text: "Italic", italics: true }),
new TextRun({ text: "Underlined", underline: { type: UnderlineType.DOUBLE, color: "FF0000" } }),
new TextRun({ text: "Colored", color: "FF0000", size: 28, font: "Arial" }),
new TextRun({ text: "Highlighted", highlight: "yellow" }),
new TextRun({ text: "Strikethrough", strike: true }),
new TextRun({ text: "x2", superScript: true }),
new TextRun({ text: "H2O", subScript: true }),
new TextRun({ text: "SMALL CAPS", smallCaps: true })
```